Outside contractors are about to start building a fan-facing chatbot for a football club. The club's ticket-refund agent, with its payment keys, already runs in the workspace the contractors would join. The developer plans to give each agent its own vault and stop there.

Separate vaults in one workspace do not keep the keys apart. In Claude Managed Agents (beta), whoever can start sessions in a workspace can reference that workspace's vaults, so a contractor's session could name the refund vault in `vault_ids`.

Workloads with different trust levels need their vaults in separate workspaces: one for the chatbot and another for refunds. Each workload should also be limited to a single workspace. Where possible, that is done with a Workload Identity Federation rule enabled only in that workspace, and otherwise with an API key scoped to it.